**We run a remote MCP server for our ticket tracker. What does it take for an agent I make in the Console to do things there as me?**

Two fields in the Claude Console's builder for Claude Managed Agents (beta) are involved. In **MCP servers**, add the remote server by entering its URL, and authenticate the agent. That authentication is what lets the agent take action on your behalf, so the URL is only half of the step. The **Tools** field is where you extend the agent's capabilities, and it accepts MCP tools together with the pre-built agent toolset. Your agent can therefore combine the tracker's MCP tools with the pre-built toolset.